**I'm checking whether our gateway logs can be matched to `request_id` on Claude for Excel's OTEL spans. The responses are streamed, so where in the stream is the ID?**

Look near the beginning. Model responses to the Claude for M365 add-in (Excel, PowerPoint, Word, and Outlook) are streamed, and the message `id` arrives in the `message_start` event close to the start of the stream. That `id` is the value to match against `request_id` on a completed `agent.stream` span, the span for a model call, in your custom OpenTelemetry collector.

Finding a person this way needs two things from your gateway or cloud provider logs: they must record that `id`, and they must identify each user. One gateway token shared by everyone does not do the second by itself.